# Decision guide: environment variables touched by Claude Code 2.1.273

Claude Code, Anthropic's agentic coding tool for the terminal, tied several changes in version 2.1.273 to environment variables. Each question below leads to one of them.

**Do requests pass through an LLM gateway?** Version 2.1.273 added five request headers meant for LLM gateways: `x-claude-code-request-class`, `x-claude-code-agent-type`, `x-claude-code-prev-tool-durations`, `x-claude-code-compaction` and `x-claude-code-context-compacted`. They are opt-in, so a team that wants them sets:

```bash
export CLAUDE_CODE_GATEWAY_HINT_HEADERS=1
```

**Does auto mode run on Bedrock, Vertex or Foundry?** On those three platforms, the release made the local classifier the default for auto mode. Anthropic's changelog qualified that default with the words "for now". To use the platform's server-side classifier instead, set:

```bash
export CLAUDE_CODE_AUTO_MODE_SERVER=1
```

**Should cost and token metrics carry real names?** The OpenTelemetry setting below was widened in 2.1.273. With it on, cost and token metrics also include the real names of agents, skills, plugins and MCP servers.

```bash
export OTEL_LOG_TOOL_DETAILS=1
```

**Is `CLAUDE_CODE_EXTRA_BODY` in use?** No new setting is needed here, but the reports sent with `/bug` and `/feedback` changed. From the last API request they kept only the model-behavior params, which are the model, the system prompt and the tools. Request metadata and `CLAUDE_CODE_EXTRA_BODY` fields were left out.

| Variable | Effect in 2.1.273 |
|---|---|
| `CLAUDE_CODE_GATEWAY_HINT_HEADERS=1` | Opts in to the five gateway headers |
| `CLAUDE_CODE_AUTO_MODE_SERVER=1` | Selects the server-side classifier |
| `OTEL_LOG_TOOL_DETAILS=1` | Adds real names to cost and token metrics |